Claude for Intune is a separate Claude app, and it runs on iPhone and iPad. Anthropic announced its availability on October 5, 2026. Being separate means that it is an app of its own, downloaded under the listing "Claude Intune." It serves organizations that use Microsoft Intune to manage their iPhones and iPads and want employees to have a managed version of Claude.